A motorcycle repair app lets riders ask which wire runs to the starter relay. Its developer pastes text copied from service manuals into the prompt, so the wiring diagrams, which hold the answer, are left behind.

PDF support on the Claude API removes that gap. When the manual is sent as a PDF, the system turns every page into an image, extracts the page's text, and supplies the two side by side. A model such as `claude-opus-5-6` therefore receives the drawing as well as the words and can be asked about diagrams, charts and other non-textual content.

The developer sends the file in a `document` content block of a Messages API request. All active models support PDF processing. The feature relies on Claude's vision capabilities, so the limitations of other vision tasks apply to it as well.